**A user links a new service mid-session**

Halfway through a session, a user connects an issue tracker that the assistant didn't have when the Messages API conversation began. The MCP connector (beta) can take on that Model Context Protocol server without the conversation starting over. Two beta names are needed. One is a connector header that supports pinned tool lists, either `mcp-client-2026-09-15` or `mcp-client-2026-11-21`. In the Python SDK's `client.beta.messages.create`, the pair looks like this:

```python
betas=["mcp-client-2026-09-15", "inline-tools-2026-09-15"]
```

The name that enables the late addition is `inline-tools-2026-09-15`.